Suppose a Python Agent SDK application runs in `acceptEdits` mode and still wants to inspect each file edit. The `can_use_tool` permission callback won't help, since edits that the mode approves execute without invoking it. The same gap exists for calls approved through `allowed_tools` or through an allow rule in settings. The mechanism that covers these already approved calls is a `PreToolUse` hook, which is run for them as well.